Diners using a wine-pairing app can tap "Why this bottle?" to read a short account of how the suggestion came about. That text used to come from Claude Haiku 4.5's reasoning. Since the move to Claude Haiku 5.5, the tap opens an empty card.

Claude Haiku 5.5 returns thinking blocks with empty text by default: the `thinking` field is blank and only a `signature` is present. The `display` option inside the adaptive thinking setting changes that. With `"display": "summarized"`, Claude Haiku 5.5 returns summarized thinking as Claude Haiku 4.5 does:

```json
{
  "model": "claude-haiku-5-5",
  "max_tokens": 16000,
  "thinking": { "type": "adaptive", "display": "summarized" },
  "messages": [
    { "role": "user", "content": "Pair a wine with mushroom risotto." }
  ]
}
```

The app then finds the thinking block in the Messages API response by its `type` and fills the card from it.